A data engineer at an online bookstore has exposed the catalog to an AI agent. One lookup returns thousands of records, each tool has several paragraphs of description, and the agent has no means of asking for less.

Under the heading Context Management, the mcp-builder skill in Anthropic's anthropics/skills repository addresses this for MCP (Model Context Protocol) servers, which give LLMs tools for working with external services. It says that agents benefit from concise tool descriptions and from the ability to filter and paginate results, and it advises designing tools that return focused, relevant data.

Following it, he would shorten the descriptions, add filtering, and return results page by page. The skill also notes that some clients support code execution, which can help agents filter and process data efficiently; it says this of some clients, not all.